Priya builds mobile apps on contract and pays for her own Claude subscription. A friend told her that coding sessions running in the cloud can now reach into her laptop, and she wants to know whether that is real, how finished it is, and whether her plan includes it.

Anthropic's Claude changelog answers this in an entry dated November 30, 2026, titled "Local tools are now available in Claude Code cloud sessions." The entry carries a Beta label. It says that Claude Code cloud sessions can now run commands on the user's computer, and that the feature is in research preview on the Pro, Max, and Ultra plans. Priya can check her subscription against those three plan names, and the Beta and research preview labels tell her what stage the feature was at when it was announced.